**`x-deny-reason: host_not_allowed` versus `Access restricted by network policy`**

`x-deny-reason: host_not_allowed` on a `403` in a Claude Code cloud session or cloud scheduled task marks a network error. It differs from a `403` carrying `Access restricted by network policy. Contact IT Administrator.`, which can occur in those same two settings and is handled as a case of blocked Claude API calls.